Docker Compose deployments of self-hosted Claude Managed Agents run a check that can delete `/workspace` volumes that are past the idle limit. It happens hourly or at a restart. For a paused agent, the run that matters is the first one after the unpause: since idle time can keep counting during a pause, that run can delete the volume of a session that is over the limit. Resetting the session's idle time just before unpausing addresses this.